Priya, a backend developer, handed Claude a database cleanup before lunch. An hour later nothing had moved, even though she had typed "go ahead" twice in the main chat.

She is using Projects in Claude Code, a public beta on Pro, Max, Ultra, Team, and Enterprise plans. A project is one ongoing conversation in which Claude starts a separate thread for each task. When a thread needs approval, its permission prompt appears inside that thread, and the thread waits until someone answers it there. Telling Claude to proceed in the project conversation leaves the thread waiting.

To unblock it, Priya looks at the **Waiting on you** group in the Overview pane's **Threads** tab and clicks the thread's row, or clicks the thread in the conversation. Once the thread is open, she answers the prompt.